**Do I have to set a font size and color for every value I write onto a non-fillable form with the research-agent PDF skill? I believe they can be left out.**

You're right, both are optional. In the `fields.json` format defined by FORMS.md in the research-agent demo of anthropics/claude-agent-sdk-demos, each field's `entry_text` object holds `text`, the string that is added as an annotation at the `entry_bounding_box` location. The optional `font_size` defaults to 14. The optional `font_color` is written in RRGGBB format and defaults to 000000, which is black. This object spells out both defaults:

```
"entry_text": {
  "text": "Johnson",
  "font_size": 14,
  "font_color": "000000",
}
```